Suppose a plain text file at `file:///example.txt` contains the words "Resource content" and is shared as a resource through the Model Context Protocol (MCP), version 2026-07-28. The address goes in `uri`, the words go in `text`, and the known MIME type `text/plain` goes in the optional `mimeType`. No `type` property appears. The resulting JSON is an instance of `TextResourceContents`.

```json
{"uri": "file:///example.txt", "mimeType": "text/plain", "text": "Resource content"}
```